Up to 10 reports a month, per organization, at no charge: that is the allowance Anthropic gives Claude Enterprise customers for reports that group a team's Claude work into workstreams and show spend, deliverables and points of friction. The limit is counted for the organization as a whole. The feature is named smart reports, and its default state is off.